Marketing claims is a four-field section of the practice profile in Anthropic's product-legal plugin. Reviewer records whether product counsel or a separate marketing legal function checks copy. Comparative claims is set to allowed with substantiation, discouraged or never. Substantiation standard states what is required before a claim ships. Common rejected claims lists patterns taken from the seed documents, the past launch reviews read during setup, with template examples such as "always-on", "guaranteed" and unqualified superlatives.